Tool chaining is where a Claude agent gets its real power. An agent is a Claude API application in which Claude is handed a goal and tools and decides how to use them. Each tool may look simple by itself, such as one that returns the current date or one that adds time to a date, but Claude can combine them in unexpected ways and chain them together to handle surprisingly complex requests.